**Estimating code execution costs for a batch job**

A team plans to have Claude analyze many datasets in a sandbox and wants to submit the work as a batch. For the cost estimate, the code execution portion uses the same pricing that applies to code execution tool calls in ordinary Messages API requests, with no separate batch price. The setup is supported: the code execution tool can be included in Messages Batches API requests.